Priya maintains a prompt that pulls invoice numbers out of supplier emails. She has a folder of emails and a spreadsheet of the right numbers, and she wants a single figure that shows how well each Claude model does.

She already has the raw material for an eval, a test that models take. In the terms of Claude Academy's Introduction to Evals course, one input paired with its expected answer is a case, so each email plus its correct invoice number is one case. To get her figure, Priya has each model she is testing run her prompt on every input, with none skipped. She then grades what came back for each case, and grading all the cases yields a score. Because every model faces the same cases, she gets a number for each one in place of a hunch.